# Migration guide: turning on Resumable Messages in an existing client

A client that already calls the Claude API has model settings, stop handlers and rendering code. Enabling the Resumable Messages beta touches each of them.

**Step 1: confirm the model.** The supported IDs are:

- Haiku: `claude-haiku-5-5`
- Sonnet: `claude-sonnet-5`, `claude-sonnet-5-5`, `claude-sonnet-5-6`
- Opus: `claude-opus-4-8`, `claude-opus-5`, `claude-opus-5-5`, `claude-opus-5-6`
- Fable: `claude-fable-5`, `claude-fable-5-1`, `claude-fable-5-2`
- Mythos: `claude-mythos-5`, `claude-mythos-5-1`, `claude-mythos-5-2`

**Step 2: branch the stop handlers.** Handlers written from another feature's instructions don't carry over. For requests that enable Resumable Messages, its recovery steps supersede what other Claude Platform features prescribe for the same stop, so route those requests to new handlers.

**Step 3: leave fallback credit retries alone.** A wrapper that adds `resumption` to every outgoing call breaks one path. A fallback credit token comes from a request made without Resumable Messages, and its retry must omit `resumption` too. A request with a fallback credit token but no resumption token fails with a 400 and the code `resumption_token_required`.

**Step 4: update the renderer.** A stream can repeat output, marking those deltas with `replayed: true`. This Python sketch works on parsed deltas, and its helper functions belong to your application:

```python
def on_delta(delta):
    add_to_block(delta)
    if delta.get("replayed") and already_shown(delta):
        return
    show(delta)
```

The block receives every delta. Only the display skips one, and only when that output is already on screen.